With no registry of AI use cases to match against, a triage can still classify a proposal using general AI governance principles, assuming a US jurisdiction, a lawyer role and a middle risk appetite. Such a run marks the reviewer note and each finding block `[PROVISIONAL]`, and its closing message begins "That was a generic run against default assumptions." It then points to the command that calibrates output to the user's registry, jurisdiction and risk appetite:

```
/ai-governance-legal:cold-start-interview
```

Anthropic's claude-for-legal repository calls this provisional mode, part of the ai-governance-legal plugin's use-case-triage skill.